A nonprofit's development officer has to report how donations changed since last quarter, how they grew across several years, and how an erratic online giving channel is moving. The statistical-analysis skill in Anthropic's Data Analyst plugin gives three growth-rate formulas:

```
Simple growth: (current - previous) / previous
CAGR: (ending / beginning) ^ (1 / years) - 1
Log growth: ln(current / previous)  -- better for volatile series
```

Simple growth answers her quarterly question, since it divides the change by the previous value. CAGR takes the ratio of the ending value to the beginning value, raises it to the power of one over the number of years, and subtracts one, which suits the multi-year figure. Log growth is the natural logarithm of current over previous, and the skill says it is better for volatile series such as her online channel.